**Finding the value a published MCPv1 record should hold**

Checking a DNS TXT record or an `mcp-registry-auth` file for the official Model Context Protocol (MCP) Registry, currently in preview, requires knowing which algorithm (`k=`) and public key (`p=`) the current login uses. Output saved before a key rotation is out of date, so the login should be rerun to derive the fresh public key. Both `mcp-publisher login dns` and `mcp-publisher login http` supply the value on each invocation, in a form such as `v=MCPv1; k=ed25519; p=<public key>`, under the label `Expected proof record:`.